**What shape is the response when listing a telemetry destination's workspaces?**

*I'm writing a parser before I have anything to test against. Does the Claude API return a bare array here, or an object?*

It returns an object. A response from List Telemetry Destination Workspaces (`GET /v1/organizations/telemetry_destinations/{destination_id}/workspaces`) has two top-level fields:

- `data` is an array of `TelemetryDestinationWorkspace` entries. It holds the entries on the current page, newest first.
- `next_page` is a string or null. A string is the cursor for the next page, which you send back in the `page` query parameter. Null means that you are on the last page.

Your parser should allow for null in `next_page`, and for an empty page, which is what a destination whose `workspaces.type` is `all` returns.